**Decision guide: evaluating a Claude Code plugin that others helped write**

Use these questions before running `claude plugin eval` (Claude Code v2.1.269 or later) on a plugin that isn't entirely yours.

*Are you hoping the eval will show that the plugin is safe?* It can't. The isolation around each run restricts the agent under test and places no boundary around the plugin's own code. A passing suite carries no information about safety.

*Should you pass `--trust-plugin`?* Only if you would run this plugin on your own machine. The flag skips the `Trust this plugin directory?` prompt. The prompt also doesn't appear when the target is the name of an installed plugin or a skills-directory plugin, or when you trusted the directory earlier, at that prompt or in an interactive `claude` session.

*Should you pass `--scaffold` or `--allow-tools`?* Both are opt-ins that you decide on for each run.

| Flag | What it turns on |
| :- | :- |
| `--scaffold` | A case's `scaffold_script` |
| `--allow-tools` | Tools beyond the read-only set |

Neither a case's `allowed_tools` field nor a skill's `allowed-tools` frontmatter can widen them. A mod in the plugin, however, can allow a call that goes past a grant, unless Claude Code's built-in guard blocks that call.

*How much weight can the score carry?* Treat it as advisory if another person wrote any part of the plugin, or if you start the plugin's real MCP servers. Hooks and servers execute outside the agent's sandbox, where they could change the files that the graders read to decide pass or fail.